**A repeating check that went quiet in a cloud session**

Kwame, a release manager, asked Claude Code in a cloud session to recheck a flaky test suite on a timer overnight, using the `/loop` command, which repeats a prompt. By morning the checks had stopped hours earlier.

In Claude Code cloud sessions, a `/loop` timer lives only as long as the container the session runs in. Once that container stops, the timer stops too.

Claude Code 2.1.319 (November 6, 2026) added a note about this to `/loop` confirmations in cloud sessions. The confirmation says that a timer stops with its container, and it offers a loop that survives. For overnight work, Kwame should read the confirmation after starting `/loop` and accept that offer, so that his checks do not depend on the container staying up.